**Paging through the Claude model list**

The Claude API returns its model list in pages, 20 items at a time by default, so a client calling `GET /v1/models` needs to know where each page begins, where it ends and whether anything lies beyond it. The response supplies that information beside the `data` array that holds the models. The page's opening ID arrives in `first_id` and its closing ID in `last_id`, each typed as a string or null. A true-or-false flag for further results in the direction requested arrives in `has_more`.